**How do I phrase a "fix this and push it" job for Claude Managed Agents? Do branch names and file paths go in special fields?**

Write the job as ordinary text and send it as a `user.message` event. For a Claude Managed Agents session (beta) that has the repository mounted and whose agent declares the GitHub MCP server, the Python call is:

```python
client.beta.sessions.events.send(
    session.id,
    events=[
        {
            "type": "user.message",
            "content": [
                {
                    "type": "text",
                    "text": "Fix the type error in src/utils.ts, commit it to a new branch, and push it.",
                },
            ],
        },
    ],
)
```

The file path and the request for a new branch both live inside the `text` string. The GitHub MCP server lets the agent create the branch, commit the change and push it.